Teams that call Claude through Amazon Bedrock or Claude Models on Google Cloud (Google managed) create their end customers' user profiles in an Anthropic organization on another platform, usually the Claude API. An alternative home exists, and it costs some visibility: a restriction or ban may not show up in a profile's enforcement fields. That alternative is an organization on Claude Platform on AWS, where user profiles don't always report restrictions or bans.